A hobby game developer left a Claude Code session running with permission checks bypassed, quit for dinner, and came back with `claude --continue`. The session no longer behaved the same way, and he suspected a bug. This is intended: a session that ended in the `bypassPermissions` permission mode and is resumed from the terminal starts in the permission mode a new session would start in. Resuming from the terminal here means `claude --continue`, `claude --resume <session-id>`, or `claude --resume <name>` with a name matching one session, all without `-p`.

To bypass permissions again, he has to enable the mode at launch. He can use one of its launch flags on the resume command, or set `permissions.defaultMode: "bypassPermissions"` in user settings, in settings supplied with `--settings`, or in managed settings.